**Is "Configure new app" always the right starting point for allowing the Claude Console in Google Admin? We use Claude Models on Google Cloud (Anthropic managed).**

Not always. Start at **Security > Access and data control > API controls**, then pick the path that matches the state of the Claude Console app for Claude Models on Google Cloud (Anthropic managed):

- **New app:** click **Manage App Access**, then **Configure new app** under **Configured apps**, and search for the app's client ID.
- **Already under Configured apps:** after **Manage App Access**, point to the app and click **Change access**.
- **Someone requested it:** click **Apps pending review**, point to the app, and click **Configure access**.

Whichever path you take, you then make the same two choices, **Scope** and **Access to Google data**.